Data lifecycle controls on Anthropic's side stop applying to session content at the moment it reaches your self-hosted Claude Managed Agents (beta) worker. Session content includes conversation content and tool outputs, which pass through the worker and stay in your environment. Anthropic cannot enforce retention for that data there and has no visibility into what the worker does with it, so retaining, redacting or deleting it follows your own policies.